Practice sessions in a job-interview coaching app on Claude Haiku 5.5, called through the Claude API, get their early answers rewritten into a summary. One test went through without error, so the developer wrote no error handling for it.

That single success is not a guarantee. Claude Haiku 5.5 runs the preserved-thinking check, which compares each replayed `thinking` block with the `system` prompt, `tools` and messages sent before it. With `prefix_mismatch_behavior` unset, a failing request might or might not get a 400, and one result promises nothing about later requests. Claude Fable 5.1, Claude Opus 5.5 and Claude Sonnet 5.5 behave the same way.

The developer has three paths: keep the history append-only (change nothing already sent), set `prefix_mismatch_behavior` to opt the request in to enforcement, or handle both the 400 and the no-error response. Opting to drop the thinking is a stopgap that silently loses reasoning.